**Terminology check. We condense the latest 20 turns into a summary and throw away everything earlier. Is that "simple compaction", or must the summary cover the entire conversation?**

That qualifies, with one condition: nothing older than the summary may be replayed verbatim. Simple compaction is the client-side shape recommended for Claude API models with preserved thinking, such as Claude Fable 5.2 and Claude Sonnet 5.5, where replayed `thinking` blocks are verified against the history that came before them. What defines it is the content of the next request, a summary plus the new user turn, and not how far back the summary reaches. Resending any older message word for word, for example the opening exchange, breaks the condition, and the scheme no longer counts as simple compaction.